Resend's connector, listed in the Claude marketplace, is an MCP (Model Context Protocol) server for the Resend email service. According to its listing, the server gives an AI agent native access to the full Resend platform through a single integration. The listing adds that users can manage all aspects of their email infrastructure using natural language. The areas it names include emails, templates, contacts, broadcasts, automations, domains, webhooks and logs.